Responses that sounded too robotic for customer-facing workflows were the weakness that Armanino, a US accounting firm, found in many large language models during a formal evaluation of the options on Amazon Bedrock. Claude, discussed in Anthropic's case study with reference to the Claude 3 model family, was judged to offer "a really personalized feel." That assessment came from the person who ran the evaluation, Armanino Product Manager Maliq Lawrence.